**Server-side compaction (beta) on the Claude API**

Server-side compaction is a beta feature of the Claude API that automatically summarizes a conversation once input tokens exceed a trigger threshold. Anthropic's May 13, 2026 article on computer and browser use calls it the simplest way to apply a custom summarization prompt. The prompt goes in the `instructions` parameter within `context_management`, and it completely replaces the default summarization prompt. Below, `COMPACT_PROMPT` is a string holding the developer's own prompt.

```python
context_management={
    "edits": [
        {
            "type": "compact_20260112",
            "trigger": {"type": "input_tokens", "value": 150_000},
            "instructions": COMPACT_PROMPT,
        }
    ]
},
```